One agent ID can stand for several configurations over time in Claude Managed Agents (beta), because edits are stored as versions. Consider a team that rewrites its research agent's system prompt on a busy afternoon. Sessions opened that morning carry on with the old prompt, since a session holds the version it started with. Sessions opened after the edit get the new prompt, provided they do not pin a version. The call that applies such an edit and produces the new version is `agents.update()`.